**My agent's login script calls an auth endpoint with a vaulted secret and gets an access token back. Is that token hidden from the model too?**

No. Claude Managed Agents (beta) shows sandbox code a placeholder for the secret stored in the vault, but a token that sandbox code fetches with that secret arrives unredacted. Move the exchange out of the sandbox: obtain the third-party token yourself and store the token in the vault.

Consider also whether the agent needs a credential for that API at all. If your application holds the key and runs the call itself, the agent needs no vault credential for it. A support agent whose order lookups are executed by your application is one example, because the order API key stays with your application.